Your event handler sees a Claude Managed Agents session go idle, asks for its files at once, and gets nothing back, although the agent wrote to `/mnt/session/outputs/`. One or two further calls to the TypeScript beta method `client.beta.files.list` are the recommended response. Output files take roughly 1-3 seconds after `session.status_idle` to appear, a brief delay known as indexing lag.